The "Create Task Command" example in the plugin-dev mcp-integration tool-usage reference names its MCP (Model Context Protocol) tool twice: once in the `allowed-tools` frontmatter and again, in full, inside the numbered steps of the command body. The steps gather details from the user, call the tool with them, and confirm the result.

```markdown
---
description: Create a new Asana task
allowed-tools: [
  "mcp__plugin_asana_asana__asana_create_task"
]
---

# Create Task Command

To create a task:
1. Gather task details from user
2. Use mcp__plugin_asana_asana__asana_create_task with the details
3. Confirm creation to user
```